Tell attesters before you begin collecting claude.ai Security posture events, because the copies you store contain personal data and last beyond their membership of the organization. When a person attests to a security control, or changes or clears an attestation, the record includes their user ID, the email address they had then, and the request's user agent and IP address. That record is an attestation activity in the Compliance API Activity Feed, open to every key covering the organization with `read:org_audit` or `read:compliance_activities`.